**If I link my cloud account, the Cyber Verification Program will work on whatever platform I use Claude through, won't it?**

Not necessarily. Linking an AWS account, Google Cloud project, or Azure subscription shows Anthropic that you administer it, so your organization's approved programs can apply there. The link can't make a program work on a platform that doesn't offer that program.

Availability is a separate thing to confirm. For the Cyber Verification Program, the Claude Help Center lists the platforms that offer it in its article on the program. Look up the platform you use to call Claude in that list before you count on the program applying to a linked account.